**Q: What's inside `input` for `AskUserQuestion`, and what do I key the answers by? Index? Header? (Claude Agent SDK, TypeScript)**

Key them by the question text. When Claude calls `AskUserQuestion` to ask clarifying questions, the `input` passed to your `canUseTool` callback holds a `questions` array. Each question has `header`, `question`, `options` and `multiSelect`, and every option has a `label` and a `description`. Loop over the array and fill a `Record<string, string>`:

```typescript
const answers: Record<string, string> = {};

for (const q of input.questions) {
  console.log(`\n${q.header}: ${q.question}`);
  q.options.forEach((opt: any, i: number) => {
    console.log(`  ${i + 1}. ${opt.label} - ${opt.description}`);
  });
  const response = (await prompt("Your choice: ")).trim();
  answers[q.question] = parseResponse(response, q.options);
}
```

`prompt` and `parseResponse` are helpers you write: one reads a terminal line, and the other turns it into labels or free text.